**Questions and answers: what archiving affects in self-hosted Claude Managed Agents**

*I archived an agent. What happens to a scheduled deployment that uses it?*
A self-hosted Claude Managed Agents server archives that scheduled deployment, which is the resource that starts sessions on a schedule. To get scheduled sessions again, create a new scheduled deployment that uses an active agent.

*Is it the same when I archive an environment or a vault?*
No. When one of those is archived or missing, the server pauses the scheduled deployment that relies on it. The creator of the scheduled deployment fixes the error and unpauses it. A blocked MCP server host leads to the same pause.

*My scheduled deployment still shows as active. Does that rule out a problem?*
It doesn't. Check its runs for an error. An active schedule keeps going while each run fails, and that lasts until the reported error is fixed.

*What do I lose by archiving a session?*
Archiving removes the session's volume, so copy any `/workspace` files that you need beforehand.

*Why did the server refuse to archive my session?*
It can refuse while the session is `running`. Wait until that status changes.

*Why archive a session at all if I plan to delete it?*
For a session that uses a memory store, archiving and then waiting 2 minutes before the delete gives the sandbox time to save its changes. Whatever was unsaved at deletion can't be recovered.